**Q: Planning a maintenance window to get our Claude Enterprise MCP tunnel off a `3.0.0-alpha` chart. What survives, what breaks, and where are the steps?**

The tunnel keeps its ID, its domain and its connectors through the upgrade. The risk to plan around is that the upgrade can cut long calls. As for the steps, they come from your Anthropic account team, because a `3.0.0-alpha` release uses different values and image names. Contact the account team before you create a token and before you run the upgrade, so put that conversation ahead of the maintenance window on your schedule.